# When an event stream goes quiet in self-hosted Claude Managed Agents

A client follows a self-hosted Claude Managed Agents session by reading its event stream. In release 0.20.0, the end of that stream doesn't prove that the agent's turn has ended, because earlier releases added two rules that close streams without reporting an error.

The first rule concerns silence. Releases after 0.16.0 began closing a stream once 10 minutes pass without an event, even though the turn might still be running. The second rule concerns identity. Releases after 0.17.0 began closing a stream 1 minute after the single sign-on token expires, while the turn carries on.

Both cases have the same remedy: the client reconnects and lists past events to recover what it missed. After a token expiry, the reconnection needs a fresh token. Operators whose clients don't reconnect yet can raise `limits.event_stream_idle_timeout` as a stopgap for the 10-minute rule.

The size of a session's event history matters too. In an upgrade from 0.16.0 or earlier, a session that holds hundreds of megabytes of events can end permanently. For scale, 10,000 turns take about 140 MB. The operator prevents this by raising `limits.max_event_read_bytes` past the session's size and adding server memory.

One event type is no longer accepted. Releases after 0.16.0 removed outcomes, so sending `user.define_outcome` returns a `400` error, and the task belongs in a `user.message` instead. An outcome that is still open at upgrade time gets no verdict, so open outcomes should finish on the old release.